Go 1.26.11 is the minimum toolchain version for compiling Anthropic's command-line tool for the Claude API yourself. A developer whose Go is at that release or a later one can skip both the install script and Homebrew, and produce the `ant` CLI from its source code with a single command:

```sh
go install github.com/anthropics/anthropic-cli/v2/cmd/ant@latest
```